The ticket-triage skill in Anthropic's customer-support plugin has Claude run duplicate detection before creating a new ticket or routing one. The process has four checks. Search by symptom looks for tickets with similar error messages or descriptions. Search by customer checks whether this customer already has an open ticket for the same issue. Search by product area looks for recent tickets in the same feature area. The last check compares the report against documented known issues.